**Annotated launcher: starting an agent as one Linked billing customer**

The Anthropic SDK, Claude Code and the Claude Agent SDK can all read a customer's OAuth access token from a configuration profile. Under Linked billing (Claude Platform OAuth, a Beta Service that can change), a sandbox is prepared in four steps: add a `user_oauth` profile, write the token, point the client at the profile, and remove other credentials. This example uses `/agent/config` as the configuration directory.

First comes the profile, saved as `/agent/config/configs/customer.json` with no `client_id`:

```json
{
  "version": "1.0",
  "authentication": {
    "type": "user_oauth"
  }
}
```

The token goes in `/agent/config/credentials/customer.json`, so `credentials` sits beside `configs`. Here `expires_at` is the token's expiry in Unix seconds:

```json
{
  "type": "oauth_token",
  "access_token": "sk-ant-oat01-...",
  "expires_at": 1793635200
}
```

That file has to exist before the agent starts. It is written again right after each refresh, and the SDK notices the new token without a restart.

The shell launcher handles the last two steps:

```bash
export ANTHROPIC_CONFIG_DIR=/agent/config
export ANTHROPIC_PROFILE=customer
unset ANTHROPIC_API_KEY ANTHROPIC_AUTH_TOKEN CLAUDE_CODE_OAUTH_TOKEN
```

The two `export` lines select the directory and the profile named `customer`. The `unset` line matters because each of those credentials can take precedence over the profile. One item is beyond the reach of `unset`: Claude Code's `apiKeyHelper` is a setting, not an environment variable, and has to be removed as well. The list is not exhaustive, so clear any other credential that the sandbox carries.